**`event_deltas[]=agent.message` for a single thread**

`event_deltas[]` is the opt-in for live previews in Claude Managed Agents (beta), and every per-thread stream takes it just as the session-level stream does. With the brackets URL-encoded, the request is:

```
GET /v1/sessions/{sid}/threads/{tid}/stream?event_deltas%5B%5D=agent.message
```

What gets previewed is plain assistant text and nothing else; a subagent's reply to its coordinator is excluded. On the client side, give each connection its own accumulator to collect the incoming pieces, and stop reading once `session.thread_status_idle` arrives.